**Q: Which response headers for cross-origin Zoom SDK embedding with SharedArrayBuffer?**

Two. According to the Web SDK Embedding guide in the Zoom plugin for Claude, which is partner-built and lives in Anthropic's knowledge-work-plugins repository, cross-origin embedding of a Zoom web SDK with SharedArrayBuffer requires both of these HTTP response headers:

```
Cross-Origin-Opener-Policy: same-origin
Cross-Origin-Embedder-Policy: require-corp
```

The first is usually shortened to COOP and the second to COEP, which is why the pair is called the COOP/COEP headers. Note the values: the opener policy takes `same-origin`, and the embedder policy takes `require-corp`. The same guide names adding these two headers as the fix when a SharedArrayBuffer error appears.